**After a threshold compaction block**

A threshold compaction block, from compaction at a token threshold, narrows what the prefix check compares on Claude models with preserved thinking, such as Claude Opus 5.6. The check normally covers all content before a resent thinking block. After the compaction block, the API compares only the messages from that block on, plus `system` and `tools`. With async tools it adds two things: each tool call still running at that block, and that call's last result before the block.